**Estimating the time left in a running eval**

To learn how much of a hill-climbing eval is done and roughly how long remains, use the runner's own reporting. The eval scaffold behind `/claude-api hillclimb`, which scores a Claude-powered app on a fixed set of cases, emits `k/N done ... ~Ns left` at 30-second intervals. The same text is mirrored to a file in the round's directory, so it can be read while the runner is still in the background. That file is `vN/progress.txt`.